**Q: A colleague mentioned that Claude Code now has a way to limit effort levels. Who is that meant for, and which kinds of accounts does it cover?**

It is meant for the people who administer Claude Code. The claude.com changelog entry, titled "Admins can now cap the effort level in Claude Code", is filed under the department "IT and admins". It lists three account types: Team, Enterprise and API.

The feature your colleague described is a setting named `maxEffortLevel`. An admin uses it to cap the effort level in Claude Code and keep spend predictable, and users remain free to choose a lower level. It applies on every provider, including Amazon Bedrock, Google Cloud, and Microsoft Foundry.